For a student who wants AI to enhance learning rather than take its place, two things can be set up with that goal in mind: an AI learning partner and a living learning journal. Configuring both is one of the skills taught in AI Fluency for students, a course on Claude Academy.